Tomás keeps the books for a small design agency on a Zoom Pro account. He is writing a nightly job that pulls usage numbers and wants to avoid running out of calls halfway through.

According to the rate-limits reference in the Zoom Plugin, a partner-built Claude plugin kept in Anthropic's knowledge-work-plugins repository, the main Zoom REST API sorts endpoints into four categories, and Pro accounts get these limits: Light 30/sec, Medium 20/sec, Heavy 10/sec and Resource-Intensive 10/min. There is also a daily ceiling: on Pro, Heavy and Resource-Intensive requests share a combined limit of 30,000 per day.

Get Daily Usage Report is a Heavy endpoint, so Tomás should keep those calls to ten per second or fewer. Because the 30,000 is combined, he must count his Heavy calls and any Resource-Intensive calls together against that one daily figure rather than budgeting 30,000 for each.